**Q: We verified `example.com` via DNS authentication for the MCP Registry. Surely that forces our remote URL to live on `example.com`, and the Registry rejects anything else?**

No such check exists. With DNS authentication or HTTP authentication, a server named `com.example/weather` proves that the publisher controls `example.com`, because that domain is the namespace in the server name. The MCP Registry (currently in preview) does not check that the remote URL in your `remotes` entry is on `example.com`.

The same caution applies when you read other publishers' listings. A `com.example/...` name tells you who controls `example.com`, but the endpoint may be on a different domain, and the Registry never verifies that the publisher controls it.